**Q: Ticket T-1050 in the agent-sdk-workshop never mentions a late payment. How is the support agent supposed to know the account is overdue?**

It learns that from a tool call, not from the ticket text. The starting `SYSTEM_PROMPT` of the customer-support breakout in Anthropic's agent-sdk-workshop includes the instruction "Look up the customer." That instruction makes the agent call the `lookup_customer` tool, which shows `status: past_due` for customer C-5560, Prismwarp Media Works. The account's notes field says that the account went past due last week because the payment method expired, and that auto-dunning emails got no response yet. With the lazy prompt, which has no lookup instruction, the agent typically skips this step and refunds a legitimate $149 charge.